OpenRush's tool list in the Claude marketplace includes three tools named for performance and analytics: `get_search_performance`, `get_website_analytics` and `get_ad_performance`. It also includes `list_connections` and `list_websites`. These five are part of the 24 tools shown for the plugin, whose listing says that a user can connect it to Claude to track their own search traffic and ad spend.